Let Claude generate the documentation, but have a human own the metric definition: Anthropic's data team gave this recommendation in "How Anthropic enables self-service data analytics with Claude" on June 3, 2026. It came from a failed experiment. A smaller, human-curated set of definitions did better on the team's evals than a set an LLM had auto-generated from raw tables and query logs, which proved net-negative. Those generated definitions seemed plausible while carrying the same ambiguities the team was trying to remove. The experiment was an attempt to bootstrap Anthropic's semantic layer automatically.